A developer generates JSON from a config file in which repository IDs are stored as integers. He is building the conditions that decide which CI tokens his organization trusts, and he wonders whether the IDs need quotation marks.

They do. In the Claude API's Create Federation Rule endpoint (`POST /v1/organizations/federation_rules`), a federation rule binds an external OIDC identity to Anthropic, and its `match.claims` field is a map of exact-match pairs with string values. Only string-valued claims can be matched with it, so IDs that look numeric are written as strings:

```json
"match": {
  "claims": {
    "repository_id": "123456789",
    "repository_owner_id": "987654321"
  }
}
```

His generator should convert the integers to strings before serializing. When a claim in the JWT is not a string, `claims` cannot match it. The `match.condition` field handles that case: a CEL expression of up to 4096 characters that evaluates to a boolean and references only the `claims` variable.